A game studio that licenses a dialogue-writing tool used to supply its own bucket and encryption key. The tool's vendor has just removed them from the studio's settings, and the studio's cloud admin asks whether he can destroy both now.

The vendor should tell him to wait. It offers Enterprise Frontier Safeguards (EFS, in beta) on Claude Models on Google Cloud (Google managed), and it manages customer-held keys and buckets on each end customer's user profile through the beta data controls API. Whenever the vendor replaces, removes, or turns off a key or bucket through that API, the holder must keep it working in Google Cloud. Here the holder is the studio. Anthropic still needs the key and bucket for the data already stored, so the settings change alone doesn't free them for deletion.